Contextual embeddings, which add relevant context to each chunk before it is embedded, produced the largest single gain of any technique in the Claude Cookbook guide "Enhancing RAG with contextual retrieval" (September 13, 2024). The guide puts the gain at about 5-7 percentage points. On its codebase dataset, Pass@5 rose from 80.92% under baseline RAG to 88.12%, Pass@10 from 87.15% to 92.34%, and Pass@20 from 90.06% to 94.29%. Pass@k checks whether the correct chunk is in the first k results.